Lena, a test engineer, raised a limit in her Claude Code settings long ago so that Claude could see more output from slow test suites running in the background. After updating, she changes the number again and sees no difference.

The setting she is adjusting is dead. Claude Code 2.1.277 (September 18, 2026) removed TaskOutput, a tool that had already been deprecated. From that release, Claude reads a background task's output file with the Read tool instead. Both controls lost their effect in the same change:

- the `taskOutputMaxChars` setting
- `TASK_MAX_OUTPUT_LENGTH`

Lena can delete either one from her configuration, since neither does anything from 2.1.277 on. If her project notes tell Claude to call TaskOutput, she should reword them to say that Claude reads the task's output file with Read.